**Does each workspace own its own CMEK key config in the Claude API?**

My mental model was that an external key config lives inside a workspace, so I've been looking for it at the workspace level. Am I wrong?

Yes, the scope is one level higher. A CMEK external key config, the `BetaExternalKey` object in the Claude API's beta organization endpoints, is scoped to the organization. Workspaces relate to it by attaching to a config. The retrieval path reflects this, since it lives under organizations: `GET /v1/organizations/external_keys/{external_key_id}`. Keep in mind that attachment has a consequence: as soon as any workspace references a config, its provider fields are effectively immutable.